**I assumed approving the Microsoft 365 connector only opens it up to members of our Claude Enterprise organization. Right?**

That's a mistaken assumption. The approval your Global Administrator grants attaches to your Microsoft tenant, the organization in Microsoft Entra, and isn't confined to your Claude organization. Once it's in place, any person in that tenant who has the Microsoft 365 connector in Claude can connect a work account, whatever Claude plan they're on. An employee using a personal Pro subscription outside your Enterprise organization could therefore link their work account. If you want to decide which people may connect, you need to limit who can connect; the approval by itself doesn't make that choice for you.